`store.migrate_database_url` (`CMA_STORE__MIGRATE_DATABASE_URL`) and `store.listen_database_url` (`CMA_STORE__LISTEN_DATABASE_URL`) set the connection strings for the `migrate` command and for the notification listener of a self-hosted Claude Managed Agents server on `store.backend: postgres`. Left unset, each one copies `store.database_url`, the main PostgreSQL connection string. That inheritance is a problem when the main string points at a connection pooler in transaction mode, because such a pooler can't carry either connection. In that setup, give both settings connection strings that avoid the pooler.